A board member at a youth sports league asks the finance chair two questions about a possible revenue drop: how much each area loses, and whether the league becomes a different kind of organization or simply a smaller one. The chair has been building two separate tables to answer them.

The side-by-side budget scenario chart that Claude draws in chat answers both through the toggle at its top. The dollar view shows what gets smaller. The percentage view shows whether the balance of the organization shifts or just shrinks proportionally. If coaching, facilities and administration keep the same shares while the total falls, the league has shrunk evenly, and if the shares move, its balance has changed. The chair types the rough split, asks to flip between dollars and percentages, and checks each view.